Analysts at a sports statistics company have their own login roles on the PostgreSQL server that also holds the self-hosted Claude Managed Agents database. Long ago, an administrator limited who could connect to that database. Now a restore is under way, and the backup is going into a second database on the same server.

Those limits don't carry over on their own. Any PostgreSQL role can connect to a new database and read its live session text, so the analysts' roles could reach the second database even though the first one keeps them out.

The rule for a self-hosted Claude Managed Agents restore: if the current database restricts `CONNECT` or has default privileges, repeat those settings right after creating the second database. The administrator therefore looks up the existing settings ahead of time and applies them as soon as the new database exists.